**Fifth save attempt, still refused under Safety Case and Transcript storage. One role is called `anthropic-efs-ingest`. Is this a temporary outage?**

Retrying won't help. In Enterprise Frontier Safeguards (beta), a bucket whose IAM roles have fixed names like that one can't receive Transcripts and Safety Cases. Don't use the setup file to update that bucket's setup either.

On Claude Platform on AWS, ask your Anthropic account team before you do anything else.

The fix is to change to a new bucket and, before saving, select it under both **Sealed Safety Data storage** and **Safety Case and Transcript storage**. Inspect the file that the dialog provides for the new bucket. If it has fixed role names, leave it unrun and contact your Anthropic account team.